To audit its onboarding, a property-inspection software vendor wrote a Java job that checks whether each customer was flagged as qualifying for Anthropic's safeguards program. The job reports none, although staff flagged several by hand in the Claude Console.

The flag is the eligibility mark for Enterprise Frontier Safeguards (EFS) on Claude Platform, and confirming it requires a beta. Retrieve the user profile with the `platform-efs-attestation-2026-11-05` beta and read `policy_attestations`. The field is `policyAttestations` in Java and PHP, and `PolicyAttestations` in C# and Go. Without that beta the field might be empty, so such a response can't confirm a mark.

The job needs one more adjustment for the marks that staff made by hand. A mark made in the Console might have the type `unspecified`, and it still counts, so the job shouldn't discard entries of that type.